# Troubleshooting: Remote Control or voice dictation stopped working after gateway setup

**Symptom.** You connected Claude Code to your organization's LLM gateway (a proxy between Claude Code and the model provider), and now Remote Control, voice dictation, or both are unavailable.

**Cause.** Each feature depends on a claude.ai identity. Remote Control uses it to pair a live session with your account. Voice dictation uses it to reach the claude.ai transcription endpoint. Neither feature works while `ANTHROPIC_API_KEY`, `ANTHROPIC_AUTH_TOKEN`, or an `apiKeyHelper` is active.

Remote Control has a second blocker: it is switched off whenever `ANTHROPIC_BASE_URL` points at a non-Anthropic host. For that reason a claude.ai sign-in by itself doesn't bring it back.

**Diagnose.** Run `claude doctor` and read its Remote Control section, which names whatever is blocking Remote Control at that moment.

**Fix.** Log in with claude.ai, then unset the variables that the feature checks:

| Feature | What to unset |
| :- | :- |
| Voice dictation | The gateway credential |
| Remote Control | The gateway credential and `ANTHROPIC_BASE_URL` |

**Cases where this fix doesn't apply.**

* If your organization has you reach the gateway through company sign-in, both features remain unavailable.
* In the Claude desktop app, gateway routing comes from the third-party inference configuration. As long as that gateway configuration is active, Remote Control is unavailable in the app. The same condition removes Anthropic-hosted cloud environments from the app's environment selector, so their absence is expected behavior and not a separate fault.